A prompt cache entry on the Claude API stores a prefix, meaning everything from the start of the prompt through the block marked with `cache_control`. It never holds one isolated block. The prefix is assembled in a fixed sequence: `tools` first, `system` second and `messages` last. When a request arrives whose prefix was not cached by a recent query, the API processes the whole prompt and caches the prefix once the response starts.